**Show me the wiring between go-spiffe and the Anthropic Go SDK. No token file, please.**

Open a JWT source from go-spiffe v2, which talks to the SPIFFE Workload API, and wrap it in a `func(ctx context.Context) (string, error)` that returns the marshaled JWT-SVID. Pass that function to the client as a federation token provider:

```go
const audience = "https://api.anthropic.com"

ctx := context.Background()
source, err := workloadapi.NewJWTSource(ctx)
if err != nil {
	panic(err)
}
defer source.Close()

fetchJWTSVID := func(ctx context.Context) (string, error) {
	svid, err := source.FetchJWTSVID(ctx, jwtsvid.Params{Audience: audience})
	if err != nil {
		return "", err
	}
	return svid.Marshal(), nil
}

client := anthropic.NewClient(
	option.WithFederationTokenProvider(fetchJWTSVID, option.FederationOptions{
		FederationRuleID: os.Getenv("ANTHROPIC_FEDERATION_RULE_ID"),
		OrganizationID:   os.Getenv("ANTHROPIC_ORGANIZATION_ID"),
		ServiceAccountID: os.Getenv("ANTHROPIC_SERVICE_ACCOUNT_ID"),
		WorkspaceID:      os.Getenv("ANTHROPIC_WORKSPACE_ID"),
	}),
)
```

The SDK calls the provider before each token exchange with the Claude API, so the workload presents an unexpired SVID. Keep `audience` identical to the value on your federation rule.